**Which Cowork skill rolls call transcripts up into themes**

To take a batch of customer call transcripts and get back named themes with counts and supporting quotes, a Claude Cowork user can run a ready-made skill instead of designing the structure from scratch. It works on a folder of transcripts and is one of the voice-of-customer skills in the Sales plugin. Its name is `/call-summary`.